Parsing one fragment of a streamed Claude tool call on its own can fail, because each fragment is only part of a JSON text. Joining the pieces and parsing after the block's `content_block_stop` event yields the object, as in this Python illustration:

```python
import json

fragments = ['{"location": "San Fra', 'ncisco, CA"}']
tool_input = json.loads("".join(fragments))
```

Pydantic's partial JSON parsing and the SDK streaming helpers are other options, and the Python and TypeScript helpers offer incremental access to parsed values. On the Messages API, these fragments are the `partial_json` values of `input_json_delta` deltas in a `tool_use` block.